Amara is building a tutoring app in Python, and her script stops with an exception named `NotFoundError`. She wonders whether her Google sign-in has broken.

On Claude Models on Google Cloud (Anthropic managed), this error concerns the model. The service returns HTTP 404 with the type `not_found_error` when a request names a model that the Anthropic organization has no access to, and the SDK client, `AnthropicGoogleCloud`, raises that response as `NotFoundError`. A missing permission would instead show up as HTTP 403.

A model ID that doesn't exist produces the same 404, so a typo looks just like a lack of access. Amara starts with the `model` value passed to `client.messages.create` and compares it with the published model IDs, such as `claude-opus-5-5`. If the ID is correct, Anthropic Support handles questions about models and API errors.